`Authorization: Bearer ACCESS_TOKEN` is the header that authenticates Zoom REST API requests in the meeting lifecycle examples of the Zoom plugin for Claude, where `ACCESS_TOKEN` stands in for the OAuth token. Calls that carry a JSON body, meaning the create and update requests, add a second header, `Content-Type: application/json`. In curl the pair looks like this:

```bash
  -H "Authorization: Bearer ACCESS_TOKEN" \
  -H "Content-Type: application/json" \
```

The request that fetches meeting details has no body and sends only the first header.